`GET /v1/sessions/{session_id}/events/stream` is the session-level stream of Claude Managed Agents (beta), and `GET /v1/sessions/{session_id}/threads/{thread_id}/stream` is the session thread stream. Either endpoint takes `event_deltas[]`, the query parameter that switches on live previews of events such as `agent.message`. The choice of endpoint matters for subagents, because the previews of a subagent show up on the thread stream belonging to that subagent.